**`e.surface` in a Claude Code mod**

`e.surface` is the value a Claude Code mod's hook checks when an app can't draw one of the mod's elements. A mod is a plugin whose hooks can return a tree of interface elements, and the Desktop app or VS Code may lack an element that works in the terminal. After confirming the gap in the elements table, have the hook read `e.surface` and return a tree made of elements the app in question is able to draw.